**Could Claude Tag get around our network rules just by writing a script or running `curl` in its sandbox?**

No. The rules of Agent Proxy, the network boundary around the sandbox, also cover code that Claude runs there, such as a `curl` command or a `fetch` call. Such a request is blocked unless its host is allowed by one of three layers: a credential's allowed websites, an allowed domain entry, or the environment's network access setting. Don't confuse a `fetch` call in code with Claude's built-in fetch tool. In an Anthropic-hosted environment, pages opened with that tool follow the environment's network access setting, and domain entries, blocked domains and connectors don't apply to them.